**Q: I came back to a Claude Code session in our self-hosted environment, sent a message, and the edits Claude made earlier weren't there. The commits were missing too! What happened?**

That's what happens when a session resumes on a fresh runner, the process in your network that executes the session. The new runner clones the repository again from the session's starting branch, so anything the session hadn't pushed is lost, whether it was committed or not. Your operator can preserve committed work by setting `--push-outcome-on-release` on every runner, after first restricting who can push to `claude/*` refs on the source remote. That push is best-effort, and uncommitted changes are lost even with the flag. Self-hosted environments are in public beta on Team and Enterprise plans.